**Worked example: reading a Genius Council answer**

Suppose a shop owner is deciding whether to open a second location and brings the question, along with rent and sales figures, to the Genius Council plugin from the Claude marketplace. The plugin draws on a council whose members are ten named problem-solving habits. The scenario is hypothetical, and the steps below follow what the plugin's listing says an answer contains.

1. **The seated members.** The owner should not assume that all ten members will speak. By the listing's account, seats go only to members whose way of working changes the answer on the facts the owner supplied.

2. **The takes.** Every seated member gives a take, meaning its view of the decision. The listing says these are built on the supplied numbers, which in this case are the rent and sales figures.

3. **The opposing voice.** One member argues the other side, so the owner also reads a case for the contrary position.

4. **The disagreements.** Where members differ over the second location, the listing says that the disagreements come with what would settle them. The owner sees both the point in dispute and what would resolve it.

5. **The close.** According to the listing, the answer finishes with three things: one recommendation, the first step of that recommendation, and a tripwire. For the shop owner, that means a single recommendation on the second location, together with the step to take first and the tripwire.